Piano students scan their sheet music, and a practice app stores each scan locally as a PNG. The developer opened one in text mode to pass it to Claude, which is the wrong way to read a binary picture file.

Vision in the Claude API takes a local image as base64, a text encoding of the file's bytes. With the Python SDK there are three steps: open the file in `"rb"` mode, encode and decode it into a string, and place that string in `data` with `media_type` set to `"image/png"`.

```python
import base64
import anthropic

client = anthropic.Anthropic()

with open("image.png", "rb") as f:
    image_data = base64.standard_b64encode(f.read()).decode("utf-8")

response = client.messages.create(
    model="claude-opus-5-6",
    max_tokens=16000,
    messages=[{
        "role": "user",
        "content": [
            {"type": "image", "source": {
                "type": "base64",
                "media_type": "image/png",
                "data": image_data}},
            {"type": "text", "text": "What's in this image?"}
        ]
    }]
)
```

The `.decode("utf-8")` call produces the string that is sent as `data`.